Sales lead Fatima has a dated pitch deck sitting in Google Drive. She already has a saved design process in Claude that makes new slides look polished, and she wants to apply it to the old deck too.

Her saved process is a Claude Skill, and Skills can work alongside tools enabled through MCP connectors, which link Claude to services such as Google Drive. With Drive connected via MCP, Fatima can ask Claude to pull the existing presentation from her Drive and improve it using the design Skill. The connector provides access to the file, and the Skill provides the packaged design expertise. She can also ask Claude to show how the Skill and the MCP connection work together. Using Skills requires code execution and file creation to be on in Settings > Capabilities > Skills.